When someone enters or leaves a Zoom meeting, the Zoom plugin's WebSocket sample finds that person's name at `payload.object.participant.user_name`; the matching events are `meeting.participant_joined` and `meeting.participant_left`. For `meeting.started` and `meeting.ended`, it takes the topic from `payload.object.topic`.

```javascript
case 'meeting.participant_joined':
  console.log(`👋 ${payload.object.participant.user_name} joined`);
  break;
```

Which case runs depends on the `event` field of the incoming message. The switch over these four event types sits in `handleWebSocketEvent`, from the plugin's guide on retrieving meeting details and subscribing to events.